The `text` field of the experimental Claude Code routine fire endpoint carries initial context for a run of a routine, a saved configuration in Claude Code on the web. Its value is freeform text, and the endpoint does not parse it. If a caller places JSON or another structured payload inside `text`, the routine receives that payload as a literal string.